**Decision guide: which constructor matches where your file lives?**

Images and documents reach the Claude API as content blocks inside a user message. The Anthropic Rust SDK, an async and fully typed library currently in beta, builds these blocks from four kinds of source. Pick by where the data is now.

| The data is | Example constructor |
|---|---|
| Raw bytes, such as a file just read from disk | `ImageBlockParam::from_bytes(chart, Base64ImageSourceMediaType::Png)` |
| Reachable at a web address | `ImageBlockParam::from_url("https://example.com/photo.jpg")` |
| Already a base64 string | `ImageBlockParam::from_base64("iVBORw0KGgo=", Base64ImageSourceMediaType::Png)` |
| A file you uploaded earlier | `DocumentBlockParam::from_file_id("file_abc123")` |

The bytes and base64 image constructors take a media type as a second argument. The URL and file ID forms above take only one argument.

You do not have to choose one source per message. `MessageParam::user` takes either a plain string or an array of mixed blocks. In the array form, put `.into()` after each image or document, and write the text with `ContentBlockParam::text`:

```rust
let client = Client::from_env()?;

let question = MessageParam::user([
    ImageBlockParam::from_url("https://example.com/photo.jpg").into(),
    DocumentBlockParam::from_file_id("file_abc123").into(),
    ContentBlockParam::text("Does the photo match the description?"),
]);
let params = MessageCreateParams::builder()
    .model(Model::ClaudeOpus5_6)
    .max_tokens(1024)
    .messages([question])
    .build();
let message = client.messages().create(params).await?;
println!("{}", message.text());
```

Everything after the message is the same as a text-only call: build the parameters, await `create`, print the text. Run it inside `#[tokio::main] async fn main() -> anthropic::Result<()>`.